A software contractor has spent a year building cost reports for companies on Claude Enterprise. Now a federal office that uses Claude for Government has hired her for a similar job, and her first question is whether she has to learn a different set of calls for fetching usage and cost.

Anthropic's changelog entry of Dec 17, 2026 answers this. The Analytics API in Claude for Government, the interface for pulling usage and cost figures into an organization's own tools, "offers the same usage and cost endpoints as Claude Enterprise." The endpoints she knows from her earlier clients are therefore the ones on offer here. Two points belong in her estimate for the office: the Analytics API in Claude for Government is in beta, and an admin turns it on under Settings > Config.